An application that sends 40 photos of 4000x3000 px each in one Claude API call should scale them down first so that no side is longer than 3,000 px. If the photos must keep their dimensions, the alternative is smaller requests, each with no more than 20 image and document blocks. Either choice is safe on every platform. Both avoid rejection under the many-image dimension limit, the tighter pixel bound that applies to all images in a request once it holds more than 20.